**Decision guide: writing a URL entry for Claude Code's MCP allowlist or denylist**

Claude Code filters MCP servers with `allowedMcpServers`, which admits matching servers, and `deniedMcpServers`, which blocks them. These questions settle how a `serverUrl` entry should be written and what to expect from it.

**How much of a host must a denylist entry block?** Ports follow the same rules in both lists.

| Goal for `staging.example.com` | Entry |
| :- | :- |
| `https` on port 443 only | `https://staging.example.com/*` |
| `https` on every port | `https://staging.example.com:*/*` |
| Any scheme, any port | `*://staging.example.com:*/*` |

The first entry lets `https://staging.example.com:8443/api` through.

**Does the entry contain a `${VAR}` reference?** In Claude Code v2.1.219 or later, the outcome depends on the list. An allowlist entry gets its values from the environment Claude Code started with and from `env` values in managed settings, and it is ignored when expansion would change its scheme, host, or path scope. A denylist entry keeps matching in that situation. It uses the same two sources, and a variable with no startup value and no `:-default` is filled from settings files outside the repository, such as user or managed settings, a step that can only widen the match. Literal URLs are the right choice for entries that enforce policy.

**Is the target a claude.ai connector?** The session type matters. The allowlist has no filtering effect on these connectors in the desktop app's local and SSH sessions, and a cloud session can present a connector under a different URL that the entry doesn't match.

**Is the target exempt?** Some servers skip the allowlist check altogether, among them Claude in Chrome in terminal sessions and servers provided through `managedMcpServers`.